**Q: New to this. I saved my Claude Code subagent's hook script on my Mac and put its path in the subagent file. Is there another step?**

One remains: make the script executable. On macOS and Linux, the validation script that a Claude Code subagent's hook runs needs this step. For the example `db-reader` subagent, whose `PreToolUse` hook checks Bash commands for SQL write keywords before they run, the command is:

```bash
chmod +x ./scripts/validate-readonly-query.sh
```

Substitute your own script's path, which must match the `command` field in the hook configuration. The `chmod` step applies to macOS and Linux. On Windows, you write the validation script in PowerShell and add `shell: powershell` to the hook entry.